Aisha, a freelance engineer, is building a Terraform module that summarizes permission rules for a client's agent. She wonders whether she needs separate logic for searching, for writing and for the toolset's defaults.

One piece of logic covers all three, because the options are identical. In the Anthropic Terraform provider (public beta), the `anthropic_beta_agent` data source retrieves a Claude Managed Agents agent, and `permission_policy` is the permission policy for tool execution. It appears at these paths, among others:

```text
tools.agent_toolset_20260401.configs.web_search.permission_policy
tools.agent_toolset_20260401.configs.write.permission_policy
tools.agent_toolset_20260401.default_config.permission_policy
```

Each of these blocks has the same three nested options: `always_allow`, `always_ask` and `auto`. The options are read-only nested attributes of `permission_policy`, not values of a single string, so Aisha's module looks at the three attribute names in each block.